# Worked example: Claude Tag in an alerts channel

An operations team has a Slack channel where a monitoring integration posts alerts, and Claude Tag (Claude in Slack) has joined it.

**An alert arrives.** Claude doesn't reply. Messages from apps, integrations, Slack workflows and bots count as channel context, and Claude answers one only when it includes `@Claude`.

**Priya asks Claude what the alert is about.** Claude has read the bot's message, so it can answer from the alert.

**Priya wants action.** To have Claude act on what an integration posted, she mentions it in the channel or in the alert's thread. She replies to the alert:

```text
@Claude triage this
```

**The team considers having the bot tag Claude itself.** A bot's `@Claude` at the channel's top level gets a reply in a thread under that message, with two exceptions. It goes unanswered when the channel's **Respond automatically** setting is off, and when the channel is a Slack Connect channel, meaning one shared with another company. A mention from a person such as Priya reaches Claude in both cases.

**The team wants less chatter.** They set the channel's **How Claude participates** setting to **Only when @-mentioned**, so Claude waits for a person to @-mention it. Claude can still reply without a mention in Priya's triage thread, because it is already part of that thread.

**They want a regular check.** For this they set up a routine, which is work Claude does on a schedule rather than in reply to a message. The routine checks the channel and posts what needs attention.